On Friday, a real estate platform released a revised set of instructions that Claude uses to write property listings. By Monday, the team's test queries against the live system were failing, with square footage missing from the output. The developer's first instinct is to patch the new text while it stays live.

The instructions are an Agent Skill, and the rollback plan for Skills on Claude Platform says to revert first. A team should maintain the previous version as a fallback. If a new version fails evaluations in production, the team returns immediately to the last known-good version.

Production requests should be pinned to a specific Skill version, so the developer points `version` back at the earlier release. The repaired Skill then counts as a new deployment, and it needs the full evaluation suite and a full security review before promotion.